A mobile game studio has Claude start the automated tests for a package, which take minutes. The developer has moved the work to a background thread, but she has no output yet and wonders what to send back for Claude's tool call in the meantime.

With async tools on the Claude Messages API, on models that support them, the answer is a running result. It is a `tool_result` block that carries the call's `tool_use_id`, sets `"status": "running"`, and says in its content that work has begun. Her Python loop returns it when it starts the work:

```python
return {
    "type": "tool_result",
    "tool_use_id": tool_use_id,
    "content": f"Started the tests of {package}. They are still running.",
    "status": "running",
}
```

The loop sends this right away. The final result follows later under the same `tool_use_id`, once the tests finish.